`agents-md` is a built-in Claude Code mod that handles `AGENTS.md` as project instructions through one option with four values:

- `claude-md-or-agents-md`, the default, loads `AGENTS.md` where the project has no `CLAUDE.md` of its own.
- `claude-md-and-agents-md` loads it beside `CLAUDE.md`.
- `managed-only` drops the project's and the person's instruction files and keeps the organization's.
- `claude-md` uses `CLAUDE.md` alone, as the engine reads it.

A loaded `AGENTS.md` is placed and framed exactly as the engine places `CLAUDE.md`, and nested ones load on a `Read`.